`CMA_agent_security_review.ipynb`, one of the Claude Managed Agents cookbooks in anthropics/claude-cookbooks, builds an after-the-fact security review of finished agent sessions. You describe what each agent may do, turn Managed Agents sessions, Messages API logs or Agent SDK logs into transcripts, and flag what looks off with rules in code. Claude then reviews each session in a dynamic workflow whose custom tool calls your code checks. The result is a ranked report with quoted evidence to act on. Parts 1 and 2 run offline.